At an architecture studio, the help desk receives two tickets from staff who say that Claude and their saved-logins tool work together differently than they remember. Oksana, the systems administrator, wants to know whether the organization's own configuration changed before she investigates laptops.

She queries `GET /v1/compliance/activities` on the Claude API, which lists activities for her tenant. Setting changes appear as `ClaudeOrganizationSettingsUpdated` activities, and each one carries an `updates` array. An entry with the `type` `password_manager_integration_enabled` records a change to the organization's password manager integration setting:

```json
{
  "type": "password_manager_integration_enabled",
  "current_value": false,
  "previous_value": true
}
```

Oksana compares `previous_value`, the state before the change, with `current_value`, the state after it. Both are optional and hold a boolean or null.